`change-option-prices`, a skill in the Variations & Personalization for Etsy plugin from the Claude marketplace, changes the price or the stock of variations on an Etsy listing. Variations are options such as size or colour. A change can apply at three levels: one option, one combination of options, or the whole grid. Typical uses include a seller wanting a size to cost more, restocking a colour or turning off an option that has sold out.